**Q: Which pattern checks does root-cause-capa run?**

Step 2 of this skill in Anthropic's Claude for Manufacturing plugin runs four, all computed:

- SPC (statistical process control) drift on the relevant characteristic, across this run and earlier ones, against computed control limits and run rules.
- Clustering by material lot, shift, operator, machine and tool change, each reported against its base rate.
- Correlation with a maintenance event, run only if Step 1's time alignment verified.
- Recurrence, carried forward from the search done when the nonconformance report (NCR) was created.

Checks that came back clean are reported, and checks that could not run are reported separately, because the skill treats those as different states.